**The Claude 4 Invite Contest: An Overview**

Anthropic ran the Claude 4 Invite Contest as a referral sweepstakes, a drawing in which chances to win came from bringing in new users. People who already used Claude invited friends and family to try Claude 4, which Anthropic then presented as its newest and most powerful model. The prize was four months of the Max plan for the Claude apps, valued at $400.

The Max plan is a paid individual subscription. At the time of the contest, Anthropic described it as two products in one subscription, the Claude app and Claude Code. It also carried Anthropic's highest individual usage limits and priority access to the most advanced features.

Taking part started with a unique referral link, which tied each new sign-up to the person who had sent the invitation. The link appeared in an in-app banner in the bottom left corner of Claude, on desktop and on mobile. A participant could send it directly to friends and family, and posting it on social media was allowed too.

Winners were chosen at random. Ten were selected each day, with drawings from May 27 to June 4, so referring many people raised a participant's odds without securing a prize.

Eligibility depended on plan, age and location: only Free, Pro and Max users aged 18 or older in a fixed list of countries and regions could enter. The full eligibility requirements and rules of play appeared in a separate document, the Claude 4 Invite Sweepstakes Official Rules.